"Can I launch this as it stands?" asks Mei, a solo founder who copied the meeting dashboard example from the Zoom plugin (anthropics/knowledge-work-plugins) and liked the results on her laptop. One part needs replacing first, and the code says so in a comment:

```javascript
// In-memory store (use Redis/database in production)
const meetings = new Map();
```

Every tracked meeting sits in that JavaScript `Map`, a key-value store held in the running process's memory. The fetch route writes to it with `meetings.set(meetingId, ...)`, the webhook handler reads and updates it, and the status route reads it with `meetings.get(...)`. All participant lists and event logs therefore depend on this one object. For production, the comment's warning is to use Redis or a database instead, so Mei moves those reads and writes to one of them before launch.